**Q: I like my own naming, so can I rename `mimeType` to `contentType` in the file object that my connector's tool receives from Claude?**

Don't. Under the experimental MCP extension `io.modelcontextprotocol/files`, the object that you mark with `x-mcp-file` (the marker for an argument that takes a user's file) has a set shape. Copy its `properties` and `required` unchanged:

```json
"properties": {
  "id": { "type": "string", "minLength": 1, "maxLength": 128 },
  "name": { "type": "string" },
  "mimeType": { "type": "string" },
  "size": { "type": "integer", "minimum": 0 },
  "digest": {
    "type": "object",
    "properties": {
      "algorithm": { "const": "sha-256" },
      "value": { "type": "string" }
    },
    "required": ["algorithm", "value"]
  }
},
"required": ["id", "mimeType", "size"]
```

After a change, Claude might not recognize the argument. Calls that set it then don't reach your MCP server, or they don't declare `upload`. One accepted edit is adding `digest` to `required` when you verify the digest.